A reviewer's comment lands in a postdoc's inbox: the arrows in his figure look convincing, but how confident is the model in them? He needs a measure of spread, not only a single estimate.

He fitted his data with veloVI, a deep learning approach to RNA velocity, which predicts where cells are heading from spliced and unspliced RNA. According to the veloVI reference in the scvi-tools skill of Anthropic's bio-research plugin, veloVI provides uncertainty estimates; the same document lists probabilistic modeling and better uncertainty quantification among its advantages over velocyto and scVelo. With a trained model named `vae`, the call is:

```python
velocity_mean, velocity_std = vae.get_velocity(
    n_samples=100,
    return_mean=True,
    return_numpy=True
)
```

This uncertainty step draws 100 samples, whereas the ordinary velocity call in that document uses `n_samples=25`. The second returned value, `velocity_std`, is the one kept as the uncertainty.